A person who wants Claude to handle finance data in Light on their behalf, within the bounds of their own account and permissions, can add the Light connector from the Claude marketplace. Light is a platform for a company's spend, bills, cards and accounting. The connector's listing states the boundary in these words: "scoped to your account and your permissions."